`opentelemetry-0_33` is a Cargo feature of the Anthropic Rust SDK, which is in beta. When it is on, the SDK emits one span per request. The spans go to the OpenTelemetry tracer provider that your application registers, so registering the provider is your application's job. The `telemetry` entry of the `anthropic` crate's reference on docs.rs shows the setup. Turn the feature on with:

```bash
cargo add anthropic --features opentelemetry-0_33
```